**Can the Accessfy plugin export results as JSON or a spreadsheet, or am I stuck with a PDF?**

Both JSON and Excel are available. The `/report` command in the Accessfy Accessibility Checker – WCAG 2.2 plugin for Claude saves an Accessfy accessibility report for a page or an HTML file, and it offers six formats: HTML, PDF, Excel, SARIF, Markdown and JSON. PDF is therefore one choice among several. The plugin, listed in the Claude marketplace with the site accessfy.ai, checks content against WCAG 2.2, the Web Content Accessibility Guidelines, and `/report` is its slash command for saving a report to keep.